# Worked example: pricing the Claude Team plan for twelve developers

Suppose twelve developers host their code on GitHub and want Claude Code, Anthropic's coding product, for everyone in the group. The figures below are those listed on the Claude Code product page.

**Eligibility.** The Team plan is for teams of 2 to 150, so twelve people fit.

**Seat cost.** The listed rate is $20 per seat per month if billed annually. Twelve seats at $20 come to $240 per month, or $2,880 over twelve months. That total leaves out applicable tax, and it can change, because price and plans are subject to change at Anthropic's discretion.

**What the plan provides.** Each seat has Claude Code, and seat management is self-serve. The plan also carries up to $500 per month in pooled API credits, meaning credits that are shared and not assigned per seat. Usage limits apply.

**Pull request features.** Since the group uses GitHub and would be on Team, it meets both conditions for two features offered to Team and Enterprise plans using GitHub. Code Review looks for bugs in pull requests, and Claude Ship, a beta feature, helps get pull requests ready to merge.

**When the answer changes.** If the group's manager also wants spend limits, those are listed under the Enterprise plan. Enterprise includes everything in Team and adds Claude Security, usage and ROI (return on investment) analytics, role-based access, spend limits and custom data controls. The $240 figure applies only to Team.